**Q: My laptop shows Claude Desktop 20.3155.2 and a colleague has 20.3155.0. Are we on different Claude Code versions, and which release notes cover us?**

You both have the same bundled Claude Code, version 2.1.358. Claude Desktop v20.3155.0 and v20.3155.1 were published on 2026-12-24, with 20.3155.0 arriving earlier that day. The follow-up update v20.3155.2 came out on 2026-12-28. All three shipped with Claude Code 2.1.358.

One set of release notes covers the three builds, and it is filed under 20.3155.1. The entry for 20.3155.0 points to those notes, and 20.3155.2 was described as an update to 20.3155.1 whose notes applied to it too. To learn what changed on either machine, read the 20.3155.1 notes.